**A job that wakes up every half hour**

A ski-lift status bot runs on a schedule. Every thirty minutes it sends Claude the same lengthy resort handbook plus the newest lift readings and publishes a short bulletin. Prompt caching is on, yet the handbook never seems to be reused between runs.

The schedule explains it. Claude's prompt cache has a default lifetime of 5 minutes, refreshed each time the cached content is used. Thirty minutes between runs is too long, so the handbook has expired before the next request arrives.

Claude Platform offers a 1-hour duration for the prompt cache as an alternative. An hour outlasts the bot's thirty-minute gap, so the next run can reuse the cached prefix. The cost is a higher cache write price than the 5-minute default, which the developer should weigh against the reuse gained.